**Sort of puzzled here: my session is healthy and the agent has `web_fetch` enabled, but every fetch comes back as an error. What org-level thing could cause that?**

Look at the **Capabilities** page of the Claude Console. Your organization's web fetch settings there also govern `web_fetch` in Claude Managed Agents sessions (beta header `managed-agents-2026-04-01`). When an administrator has turned web fetch off, calls to `web_fetch` give the agent an error result instead of page content. The session does not end because of it, which matches what you see: a live session with failing fetches. Ask an administrator whether web fetch is turned off for the organization.